A photo-captioning pipeline decides whether to retry or skip a file by searching the error response for certain phrases. The developer dislikes how much depends on that string matching.

Error codes, added to the Claude SDK on November 4, 2026, let code handle one cause of an error without parsing the response body. Each API error carried three things: the API's error code, its message, and its details. Each error code also had its own exception class, so a handler could catch exactly the cause it cared about and let the rest pass through. Go was the exception in form: there, each error code was a constant.

Using error codes required updating to the latest version of the SDK. For the pipeline, the order of work is to update the SDK, replace each phrase search with a handler for the matching error code, and log the message and details.